A hooks module is one of the components a Claude Code plugin can contain. It holds hooks, which Claude Code runs at points in its lifecycle, written as JavaScript functions. Beyond that, a hooks module can draw panes and add commands. Any plugin that has a hooks module is called a mod, and some mods are built into Claude Code.